Several signature lines sit on the signed log summary, and a developer at a genealogy website cannot tell which belongs to which key, so the script tries them all and ignores misses.

Checkpoints of the Access Transparency transparency log (beta) allow an exact match. For one key, find the signature line named for the organization's origin (`axt.anthropic.com/<your organization UUID>`) whose first 4 decoded bytes equal the key's `key_hash`. Verify the remaining bytes with that key's `public_key`.

Misses cannot be ignored for required keys, which are determined from Anthropic's Published key fingerprints table for the fetch date. Reject a newly fetched checkpoint when a required key is missing from the served key set, has no signature line, or has a signature that fails. Reject it also when no key is required at all, for example because the verifier supports none of the algorithms.